**Comparison: risk, parameters and adversity in the scientific-problem-selection skill**

Anthropic's scientific-problem-selection skill, part of the Bio-Research plugin in the knowledge-work-plugins repository, helps scientists choose and steer research projects. Three of its core concepts each warn against mistaken responses and name a recommended course.

| Concept | What the skill warns against | What it recommends |
|---|---|---|
| Risk Paradox | Taking no risk gives incremental work; a project that needs multiple miracles should be avoided or refined | Befriend risk, and keep it understood, quantified and manageable |
| Parameter Paradox | Fixing too many parameters causes brittleness; fixing too few causes paralysis | Fix ONE meaningful constraint |
| Adversity Principle | Being surprised by a crisis, or wasting it | Fix the problem and upgrade the project simultaneously |

The first two concepts describe a balance between extremes. The third describes how to regard setbacks: the skill holds that crises are both inevitable and opportune.

For a project already under way, the framework points to Skills 5-7 of its nine component skills. They differ in purpose, output and listed time:

- **Skill 5, Decision Tree Navigation**, plans decision points and what the framework calls the "altitude dance". The framework also describes this skill as navigating between execution and strategic thinking. It takes 2 days and yields a Decision Tree Map.
- **Skill 6, Adversity Response**, prepares for crises as opportunities. It also takes 2 days, and its output is an Adversity Playbook.
- **Skill 7, Problem Inversion**, is for navigating around obstacles. At 1 day it is the shortest of the three, and it ends in a Problem Inversion Analysis.